**Q: I'm on Windows and I see two different install commands for Claude Code. I honestly can't tell which kind of window I have open. Help?**

Look at your prompt. If it shows `PS C:\`, you are in PowerShell. If it shows `C:\` with no `PS` in front, you are in CMD. Each shell has its own native install command for Claude Code.

In PowerShell, run:

```powershell
irm https://claude.ai/install.ps1 | iex
```

In CMD, run:

```batch
curl -fsSL https://claude.ai/install.cmd -o install.cmd && install.cmd && del install.cmd
```

The commands are not interchangeable. PowerShell can reject the `&&` in the CMD line, and CMD does not recognize `irm`, so match the command to the prompt you see.